**Where do I find the bucket name and region for our External Storage?**

*So I fetched our External Storage from the Claude API and I'm trying to confirm which AWS account and bucket it actually points at. Is that in the response somewhere?*

Look inside `provider_config`. In the documented example response for the beta Get External Storage endpoint (`GET /v1/organizations/external_storage/{external_storage_id}`), an AWS bucket's `provider_config` has four keys, `account_id`, `bucket_name`, `region` and `type`:

```json
{
  "account_id": "111122223333",
  "bucket_name": "acme-safety-retention",
  "region": "us-east-1",
  "type": "aws"
}
```

The `type` value also matters for IDs: through Claude Platform on AWS, storage with `type` set to `aws` is identified by its bucket ARN instead of an `estrg_` ID.